Lena maintains an MCP server for a coworking space, used through Claude Code. She has been telling members to memorize function names and mention them in each request, on the theory that Claude needs to be told which one to run.

Claude makes that choice itself. An MCP tool is something on the server that lets Claude take an action or fetch data, and each tool has a description. In Claude Code, Claude reads each tool's description and calls the tool when a task needs it. With `find_available_rooms` described as listing the rooms available at a given time and `book_room` described as booking a room, a member can write, "Book a room for Friday at 9 a.m." A member can still ask Claude to use a particular tool, but can't run one like a command.